A bookkeeper named Tobias has built an automated assistant that spots overdue bills for his clients. It finds them reliably, but then it stops, because the next step is telling a person that payment is late.

The Bird plugin in the Claude marketplace is pitched at exactly this gap. Bird's listing argues that every AI agent eventually has to reach a human, and it gives five examples: verifying a sign-up, confirming an order, chasing an invoice, answering an inbox and placing a call. Tobias's case is the third of these.

Bird's answer is to connect its service to Claude so that the outreach really happens. According to Bird, a connected Claude does all of these tasks for real, using email, SMS, WhatsApp or a phone call, so the reminder about an unpaid invoice actually goes out to the customer.